`/v1/complete` is the Text Completions endpoint that `client.completions.create()` called in the `anthropic` Python SDK 0.x. Version 1.x of the SDK removes that method, so a project that still uses it breaks on upgrade. Each call has to be rewritten as `client.messages.create()`, the Messages API method. Among the changes between 0.x and 1.x, this port is the only one that is not mechanical: the prompt string is restructured into messages, and the code that reads the result changes as well.